**How to use message threads with the Messages API**

Message threads is a feature of Anthropic's Messages API that lets a client send only new messages on each turn in place of the whole conversation history.

1. **Check your platform.** As of the November 2, 2026 announcement, the feature was in public beta on the native Claude Platform, Claude Platform on AWS, Claude in Microsoft Foundry, and Claude Models on Google Cloud (Anthropic managed).

2. **Add the parameter.** Include the `thread` parameter in your Messages API requests.

3. **Start the thread.** Put the full conversation in the first request. That request begins the thread.

4. **Continue the thread.** In every request after the first, send two things only: the new messages and the ID of the previous response.

5. **Handle expiry.** A thread expires 5 minutes after its last request. When that happens, your client resends the full conversation, which starts a new thread. The client therefore has to be able to send the complete conversation again after a pause of that length.

The later requests can be short because Anthropic keeps the thread between turns. Each thread is held in memory, where it is encrypted, and it is not written to disk.